**Q: I dumped the audio bytes from a Zoom Video SDK session on Windows to disk, and now I'm staring at a file I can't interpret. I figured it was 44.1 kHz. What format am I really holding?**

It isn't 44.1 kHz. According to the Raw Audio Capture example in the Zoom plugin (Anthropic's knowledge-work-plugins repository), raw audio from the Zoom Video SDK for Windows is PCM, meaning uncompressed samples, at a sample rate of 32000 Hz. Samples are 16-bit signed with little-endian byte order, and the channels are either mono (1) or stereo (2). The example lists assuming 44100 Hz instead of 32000 Hz as a common issue with FFmpeg. To check a given buffer, call `GetSampleRate()` (usually 32000) and `GetChannelNum()` on the `AudioRawData` object.